"The responsive pleading was submitted" is the kind of sentence a law school clinic's client should not receive in a case update. "We filed your answer with the court on [date]" is the preferred way to report the event. This contrast serves as the illustration of plain English for clients in the `status` skill of the legal-clinic plugin, which Anthropic publishes in its anthropics/claude-for-legal repository on GitHub.